Every brief that a museum's exhibit-research agent produced last month was accepted, so its developer multiplied the cost of a typical brief by the number of briefs to check the Claude API bill. The real total came out far higher.

Spend tends to concentrate in a workload's expensive tail, meaning its few costliest tasks, and this happens even when nothing fails. In one 20-problem research run, two problems carried 43% of the spend. The cost of a median task says little about a total shaped like that.

So the developer should price the tail and not the median. That means comparing Claude models on the hardest tenth of the briefs, where the money goes, and measuring cost per completed task there. The 43% figure describes one run and is directional; the museum's own traffic has to supply its number.